Players of a text adventure spend hours in one conversation with Claude Sonnet 5.5 as narrator. Walking between rooms needs little work, while boss puzzles need careful logic. The developer changes the request-wide setting before each puzzle and notices that cached history stops being reused.

Changing the top-level `output_config.effort`, which controls token spending on the Claude Messages API, can invalidate all or part of the prompt cache. Per-message effort avoids this. On supported platforms, Claude Sonnet 5.5 accepts a per-message `output_config`, delivered with a `system` message in `messages`, that switches the level partway through a conversation and preserves the cache.

One condition applies. The game must use adaptive thinking, the model's default. With `thinking: {"type": "between_tools"}`, the mode for replying without up-front thinking, effort is fixed for the conversation, and a per-message `output_config.effort` at a different level returns a 400 error.